**Q: Nearly every OAuth scope in the role permissions I pull with Anthropic's Terraform provider looks hashed. I figure that's expected and not a bug?**

It is expected. In the `anthropic_beta_rbac_role_permissions` data source (`anthropics/anthropic`, public beta), `connector_scope.scope` is the OAuth scope the permission names, which the role may receive when tokens are minted for the connector.

The field follows the same encoding rule as `connector_tool.tool_name`. A scope that contains characters outside `[a-zA-Z0-9_-]`, or that collides with a reserved form, appears server-encoded in a stable `{prefix}_{32-hex}` form. OAuth scopes routinely contain `:` and `/`, and both characters fall outside the allowed set, so most scopes appear encoded.